A translation agency's developer keeps an agent definition in `translator.yaml`, with `model` set inside it. To try a different model, she plans to leave the file alone and add `--model '{id: claude-sonnet-5-6}'` on the command line, as she already does with `--name`.

With the Anthropic CLI, `ant`, that override isn't dependable. When a stdin body is merged with flags, a flag wins over the same top-level scalar or array field. For an object field, such as `model` on `beta:agents create`, which side wins can depend on the `ant` version, so her laptop and the CI runner might disagree. The object belongs in the body or in flags, not both. Since she wants to switch models often, she removes `model` from the file:

```sh
ant beta:agents create --model '{id: claude-sonnet-5-6}' < translator.yaml
```

Editing `model` in the file and dropping the flag works equally well.